"Beta" is the tool runner's status everywhere it is supported on Claude Platform. The tool runner, the SDK helper that runs tools when Claude calls them, is in beta on every model, including `claude-opus-5-6`, `claude-sonnet-5-6` and `claude-haiku-5-5`. It is also beta on each platform: the Claude API, Claude Platform on AWS, Amazon Bedrock, Amazon Bedrock (bedrock-runtime), both Google Cloud offerings and Microsoft Foundry. The same label applies to the Messages API and, where listed, to Managed Agents.